**Worked Example: Reviewing a Marketing Deck Against the Acme Reference**

Suppose a Marketing deck is checked against REFERENCE.md, the sample brand reference for the made-up Acme Corporation in the applying-brand-guidelines skill of Anthropic's claude-cookbooks repository.

**Slide 1** has no logo, a generic blue header and a title in a script font. The quick reference card requires the logo on the first page or slide, correct brand colors with no variations, and approved fonts only, and it bans decorative or script fonts. The header should be Acme Blue #0066CC.

**Slide 2** shows a stretched Acme logo beside a competitor's logo, over an unapproved gradient, with slang in the caption. Each item is on the never-use list: pixelated or stretched logos, competitor logos or references, unapproved colors or gradients, informal language or slang. The card instead asks for a professional tone and consistent formatting.

**Slide 3** puts gray text on a blue background, where the accessibility standards call for white. On a white background, text would be Acme Navy. The minimum contrast ratio is 4.5:1 for body text and 3:1 for large text.

**Slide 4** uses secondary colors and an approved photograph. It passes, because Marketing may use the full secondary palette and approved imagery. Marketing also follows social-media-specific guidelines when applicable.

A final pass covers the seven common mistakes: wrong blue, stretched logo (aspect ratio must be maintained), too many colors, mixed font families, missing first-page logo, a date not written "Month DD, YYYY", and inconsistent decimal places (currency takes 2, percentages 1). To keep the gradient, the team would submit an exception request to the brand team with a business justification.